# Concentriq LS plugin tools, compared by verb

The Concentriq LS plugin, found in the Claude marketplace on claude.com, links Claude to Concentriq LS so that users can search their pathology images, annotate them, and get insights on them. Its listing names 24 tools, the operations that Claude can call. Comparing three families of those tools shows how the names are built from a verb and an object.

| Family | `list_` tools | `get_` tools | Other |
|---|---|---|---|
| Folders, image sets, image set groups | `list_folders`, `list_image_sets`, `list_image_set_groups` | `get_folder`, `get_image_set`, `get_image_set_group` | none |
| Images | `list_images` | `get_image_metadata`, `get_image_region`, `get_associated_image`, `get_viewer_urls` | none |
| Embeddings | `list_embeddings_models` | `get_embeddings_job_status`, `get_image_embedding_details` | `estimate_embeddings_job` |

The first family is the most regular. Folders, image sets and image set groups each have a matched pair, with a plural `list_` tool and a singular `get_` tool, for six tools in total.

Images follow a different pattern. One `list_` tool stands beside four `get_` tools, whose names refer to metadata, a region, an associated image and viewer URLs.

Embeddings account for four tools. This family holds the only name in the plugin that begins with `estimate_`, and two of its names refer to an embeddings job: `estimate_embeddings_job` and `get_embeddings_job_status`. The spelling varies within the family, since `get_image_embedding_details` uses the singular "embedding" and the other three use "embeddings".